No broken link should appear in a deal flow slide's table: a row whose `transaction_id` fails to yield a valid Capital IQ URL simply goes without its link cell. Overflow has a rule too. Once notable deals exceed six, only the top six, ranked by deal size, are listed, followed by a footnote reading "+N additional deals not shown." Both table rules are part of funding-digest, the single-slide funding recap skill in the partner-built S&P Global plugin kept in anthropics/financial-services.